A property management app collects inspection reports from tenants: long typed notes, plus photos of cracked tiles and leaking pipes. Its developer currently chops each report into small pieces and handles the photos in a separate step. He wants to know how much a single request could hold.

Claude Haiku 5.5 (`claude-haiku-5-5`) accepts both text and images as input, so notes and photos can go to the same model. What comes back is text, which suits a written repair list.

Its context window is 1M tokens, so notes and photos that total less than that fit together. The response has a separate ceiling: on the synchronous Messages API, Claude Haiku 5.5 produces at most 128K output tokens. He should plan the input around the 1M figure and the repair list around the 128K figure.